A wedding photographer fell behind during the busy season. In September she needs to finish June's books, and she wants the files on her laptop as well as in cloud storage. The close-month skill in Anthropic's small-business plugin takes two arguments that handle this. The first, `--month`, picks the month in `YYYY-MM` format. Its default is the previous calendar month, which in September would be August, so she has to name June with a value such as `2025-06`. The second, `--save-to`, picks where the files go and accepts three values: `files` (Drive / OneDrive), `desktop`, or `both`. Its default is `files`, so a local copy alongside the cloud copy calls for `both`. An owner closing last month to Drive or OneDrive can leave both arguments out.